**True or False: Network Access and Installs in Agent Skills**

Agent Skills are bundles of instructions and optional scripts that Claude loads on demand. Judge each statement about them, then read the answer.

**1. "A Skill used through the Claude API can call a public weather service if its script includes the URL."**
False. On the Claude API a Skill has no network at all. External API calls and internet access are both off the table, whatever the script contains.

**2. "claude.ai always blocks Skills from the internet."**
False. Connectivity on claude.ai varies. A Skill may be fully connected, partly connected or cut off, according to user or admin settings.

**3. "claude.ai always lets Skills go online."**
False, for the same reason. Neither extreme is guaranteed, so a Skill written for claude.ai has to allow for all three cases.

**4. "The weather Skill from statement 1 could reach its service from Claude Code."**
True, provided other programs on that computer can reach it. Claude Code gives Skills full network access, equal to that of any other program running on the user's computer.

**5. "Since a Claude Code Skill can download a library, it might as well install it system-wide."**
False. Global installation is discouraged in Claude Code. A Skill should keep its packages local so that it does not interfere with the user's computer.

**6. "The three surfaces can be summarized as none, varying and full."**
True for network access: none on the Claude API, varying on claude.ai, and full in Claude Code.